# How to Prepare an Authorization Server for a Claude Connector

A working MCP endpoint is only part of an OAuth connector for Claude. The authorization server, which signs users in and issues tokens, has requirements of its own. Work through these steps before testing a connection.

1. **Publish discovery metadata.** Serve it from the authorization server's `/.well-known/` paths. Claude accepts either RFC 8414 authorization server metadata or OpenID Connect Discovery 1.0.

2. **Open the host to Anthropic's egress range.** The authorization server's host must be reachable from the IP range that Anthropic publishes. Discovery requests to it originate from the same range as Claude's requests to the MCP server. Review any web application firewall (WAF) in front of the identity provider, because it can break the flow while the MCP server stays reachable.

3. **Enable S256 PKCE.** PKCE protects the authorization code with a code challenge. Claude attaches a `code_challenge` and `code_challenge_method=S256` to each authorization request, however it was registered as a client, so the server has to support that method.

4. **List `offline_access` if refresh tokens depend on it.** Claude adds the `offline_access` scope to its request, to obtain a refresh token, when the authorization server metadata includes it in `scopes_supported`.

5. **On Microsoft Entra ID, register the MCP server URL.** Add it as an Application ID URI on the Entra app registration. Without that entry, the token request fails with `AADSTS9010010`. This step is specific to Entra ID.

These requirements hold for claude.ai, Claude Desktop, Claude mobile, Claude Code and Cowork, which share the same authentication infrastructure.